The developer of a log analysis assistant has written a rough classifier that labels each query result as "simple" or "needs more thought", hoping to trigger extra reasoning only on the hard ones. The rules keep growing and still misjudge cases.

Claude already makes this judgment. Interleaved thinking, meaning thinking between tool calls, belongs to adaptive thinking on Claude Platform, so Claude determines when a tool result calls for more thought. It may reason after one log query and move directly to the next call after another. In a Python Messages API request on `claude-opus-5-6`, this parameter selects adaptive thinking and makes summarized thinking readable:

```python
thinking={"type": "adaptive", "display": "summarized"}
```

The developer can then see which results Claude chose to think about.